Version control issues and knowledge silos were the result, Anthropic said, when teams passed prompts around by copying and pasting them between documents or chat applications. Yet prompt work often involves several roles at once, including developers, domain experts, product managers, and QA specialists. Anthropic's response was to introduce shareable prompts in the upgraded Anthropic Console.